A video editor who also writes scripts needs caption files from Zoom meetings in two formats and keeps mixing up which one uses a comma in its times.

The multi-format transcript example in the RTMS skill of the Zoom plugin (anthropics/knowledge-work-plugins) lays the differences out. The VTT file starts with the header `WEBVTT\n\n`, and `formatVttTimestamp` produces times shaped HH:MM:SS.mmm, with a period before the milliseconds. SRT reuses that string and swaps the period for a comma. Each SRT cue, meaning one timed caption entry, also has an index line above it that begins at 1 and goes up by one.

```javascript
function formatSrtTimestamp(ms) {
  return formatVttTimestamp(ms).replace('.', ',');
}

fs.writeFileSync(`${baseDir}/transcript.vtt`, 'WEBVTT\n\n');
let srtIndex = 1;

const srtLine = `${srtIndex++}\n${formatSrtTimestamp(relative)} --> ${formatSrtTimestamp(endTime)}\n${userName}: ${text}\n\n`;
```

The separator is shared: both formats put ` --> ` between start and end. Two seconds therefore appears as 00:00:02.000 in VTT and 00:00:02,000 in SRT.